**Decision guide: does this question call for Rippit?**

Rippit is a Claude marketplace plugin that gives Claude a data platform for large datasets. Three checks help decide whether it suits a piece of work.

**1. How much data does the question need?**
Rippit is meant for questions that require more data than Claude can read on its own. Typical cases involve every account, every conversation or every record across a company's tools. Rippit's listing says that, after the data has been connected, uploaded or sent through the bulk ingest API, Claude can query millions of records in seconds and apply AI analysis to each row, not only to the handful that fit in a conversation.

**2. Can the data get in?**
Claude can bring data into Rippit by four routes:

- pre-built integrations such as Gong, Salesforce, Zendesk, Intercom and Snowflake, among others
- CSVs and files
- the bulk ingest API
- targeted web content, through Exa

**3. Does the goal resemble the uses that Rippit describes?**
By the account in Rippit's listing, the teams that use it with Claude work in sales, marketing, product and CX (customer experience). The listing names five aims for them: catching risk early, identifying product bugs impacting key customers, influencing roadmap decisions, tracking competitor moves, and understanding what customers are saying in their own words.

A question that spans a whole dataset, draws on data reachable by one of those four routes and serves a goal of this kind matches the purpose that Rippit states for itself.